**Covering every call of a file tool in Claude Code**

Sometimes the location doesn't matter and a permission rule should apply each time Claude uses a tool, wherever the file is. For Claude Code's `Glob`, `Grep`, `Write`, `NotebookEdit` and legacy `MultiEdit` tools, leave the path off and write the bare tool name. The rule below allows `Glob` on any path. A rule limited to certain paths needs `Read(path)` or `Edit(path)` instead.

```json
{
  "permissions": {
    "allow": [
      "Glob"
    ]
  }
}
```